# Design note: service-account access to a Claude Desktop bootstrap server

**Problem.** Devices must fetch their Claude Desktop configuration from our bootstrap server, the HTTPS endpoint named by `bootstrapUrl`, with a service credential and no browser step. Embedding `user:password@` in the URL is not possible, because Claude Desktop refuses such a `bootstrapUrl`.

**Approach.** Use request-headers mode, which offers two keys that can be set separately or together. `bootstrapHeaders` is a JSON object whose headers accompany every bootstrap fetch. `bootstrapHeadersHelper` is the absolute path of an executable that writes such an object to stdout. We use the helper so that a script can fetch a short-lived token from our secrets manager.

```json
{
  "bootstrapUrl": "https://YOUR_BOOTSTRAP_HOST/user/bootstrap",
  "bootstrapHeadersHelper": "/usr/local/bin/bootstrap-headers"
}
```

We leave `bootstrapOidc` unset. In that state the app accepts the headers as sufficient authentication and fetches without asking the user to sign in. If a user does sign in, their bearer token takes the place of any `Authorization` header we supply.

**Delivery.** The app reads these two keys from device management or the local configuration file and never from the bootstrap response, so changes to them ship through those channels. Header values are masked in the diagnostic report. Origin pinning works here exactly as in device-code mode.

**Error handling.** After a `401` or `403`, the app discards the cached helper output, and the next fetch re-runs the helper. The rest depends on timing:

- On a background check, the app keeps the running configuration and tries again at the next check, with no prompt.
- At launch, the app also shows a sign-in prompt, which works only against a server that implements the device-code grant.

Our server is headers-only, so it returns `401` or `403` solely when the credential is genuinely unusable.